**Q: I'm a CISO, not an attorney. Why does my impact assessment from the claude-for-legal plugin say "effective date: confirm with counsel" instead of giving a date?**

The `aia-generation` skill in Anthropic's `ai-governance-legal` plugin reads `## Who's using this` in `~/.claude/plugins/config/claude-for-legal/ai-governance-legal/CLAUDE.md`. If the role there is Non-lawyer, an uncertain date, deadline, phase-in, threshold or effective date, one that would otherwise carry `[verify]` or `[verify-pinpoint]`, is replaced with wording such as "effective date: confirm with counsel" or "threshold: confirm with counsel". The skill's reason is that a reader who doesn't know what `[verify]` means would read a tagged "effective February 1, 2026" as plain fact. Lawyer-role users see the inline `[verify]` treatment, since they know the tag.